**Q: I'm new to the initiating-coverage skill. Where does it find the information for the charts about the company itself, like its history, leadership and customers?**

Those five charts draw on the company research document written in Task 1 (Company Research). Task 4 (Chart Generation) of the initiating-coverage skill, in the equity-research plugin of the anthropics/financial-services repository, pairs each chart with one part of that document. chart_05 Company Overview uses the Company Overview section, and chart_06 Key Milestones uses Company History. chart_07 Org Structure is built from the Management Team section. chart_08 Product Portfolio comes from Products & Services, while chart_09 Customer Segmentation comes from Customers & Go-to-Market. These five are among the nine required charts that depend on Task 1.